**Q: Am I right that the cost number on a Claude Managed Agents session is worked out at public list prices? Also, mine sometimes isn't there at all.**

You are right about the pricing. In the Claude Managed Agents beta Sessions API, `list_cost` is the session's cumulative cost across all turns, priced at public list rates. It is a field of `BetaManagedAgentsSessionUsage`, the object that reports a session's cumulative usage.

A missing value is also expected behavior. The field is optional, and it is absent until cost tracking is available for the session. Its type is `BetaMonetaryAmount` or null, so code that reads `list_cost` should handle three cases: a monetary amount, a null, and no field at all.